**Our Owner wants to switch on Send file content for Inference hooks tomorrow. What should I check on the server first?**

Check the request body limit. An Inference hooks frame of any kind never exceeds 64 MiB, and your AI security server must accept bodies up to that size before the setting goes on. Many servers ship with default limits far below that.

If you can't raise yours, an Owner must lower **Largest file size (MB)** until file frames, the requests sent for uploads, stay under what your server accepts. That fix is partial: the setting doesn't make prompt frames, which carry conversation transcripts, any smaller. Inference hooks are available only to Claude Enterprise organizations, and file checks are in beta.